A CFO reviewing ledger-versus-chain mismatches spots a row that is off by billions of tokens, yet it sits near the bottom of the page. She also wishes she could view everything wallet by wallet.

The placement is intended. The `tres-recon-gaps` skill in the TRES Finance plugin for Claude Code always orders by fiat gap, the gap's value in money, and never by token gap. A very large token gap with tiny fiat value still shows, but it lands near the bottom.

By default, the skill groups rows sharing the same `asset.symbol` and shows the net fiat gap in each group header. Groups are sorted by absolute net fiat gap descending, and rows within a group by absolute fiat gap descending. If the CFO asks for a wallet view, the skill groups by `belongsTo.identifier` instead and applies the same sorting logic.